Style Advisor is an AI stylist on JCrew.com that J.Crew launched on November 12, 2026. It uses Claude, Anthropic's family of AI models, to help customers shop by complete outfit instead of by individual product. Anthropic's article on the launch described the tool as a more personalized way to shop online, one that offers complete looks.